Jonas, a freelance web developer, has eight slash commands in his Claude Code plugin. They all do everyday chores of about the same size, and he can't think of a sensible way to group them. He wonders whether he needs folders at all.

The component-patterns reference in the plugin-structure skill of Anthropic's plugin-dev plugin recommends a flat structure for this case, meaning a single directory that holds every command file:

```
commands/
├── build.md
├── test.md
├── deploy.md
├── review.md
└── docs.md
```

The reference suggests it for plugins with 5-15 commands in total, when all commands are at the same abstraction level and there is no clear categorization. It lists three advantages: the layout is simple and easy to navigate, it needs no configuration, and discovery is fast. Jonas's eight ungroupable commands meet all of those conditions, so they can stay together in `commands/`.